**Q: Cheat sheet, please: failure cause versus what to do, for a plateaued `/claude-api hillclimb` run.**

A: When hill-climbing a Claude-powered app against a fixed eval stalls, remaining failures fall into five root-cause buckets. The "artifact" is whatever you're tuning.

| Bucket | Action |
|---|---|
| Artifact gap | Keep iterating on content |
| Grader disagreement | Fix the grader, then re-grade every variant from stored outputs |
| Harness / infra | Fix the harness, and exclude errored cases from the denominator until then |
| Structural | Reorganize the artifact |
| Variance | Report best-so-far, then offer more reps or a new target |

Only the first row calls for another content round. Dispatch each cluster to its own action. If a failure matches no row, consider changing the target.